**After I finish setting up Claude for on-call, what have I actually created?**

You've created an Access bundle. In Claude Tag on-call, available on the Team and Enterprise plans, your organization's on-call is a bundle that carries the connections, repositories, and skills Claude uses for incident work in Slack. Setup at `claude.ai/oncall` builds it for you, and afterward it's edited in Give Claude access.

The bundle attaches to the Slack channels you picked during setup. If you schedule routines in those channels, such as a morning incident digest, they run alongside the on-call. So the same channel can have Claude doing incident work with the bundle's tools and also posting your scheduled digest.